**We run our telemetry collector on `localhost` in the same pod as the Claude apps gateway. Will that keep working if we switch to proxy-only egress?**

Not under that name. While proxy-only egress (v2.1.277 or later) is active, the gateway hands hostnames to your forward proxy and refuses `localhost`-style names. A collector or identity provider on the pod's own loopback needs an address that the proxy can reach. Turning on `CLAUDE_GATEWAY_ALLOW_LOOPBACK` isn't a workaround, because proxy-only egress stays off when that variable is on.

After readdressing the collector, allow it in the proxy. The proxy must allow every destination the gateway needs, including an internal collector and any host you configured by IP address. Its allowlist still has to be at least as strict as the gateway's own check.